Kwame heads a three-person legal department and plans to install more than one of Anthropic's legal plugins. He does not want to describe his company from scratch each time.

The plugins in the claude-for-legal GitHub repository share a company profile at `~/.claude/plugins/config/claude-for-legal/company-profile.md`. The corporate-legal plugin's cold-start-interview skill tells Claude to look for that file.

If it exists, Claude is to read it and show a one-line confirmation: "You're [name], [practice setting], at [company], [industry], operating in [jurisdictions]. Right? (Or say 'update' to change the shared profile.)" If Kwame confirms, the company questions are skipped.

If the file is missing, Claude is to ask the company questions, write the answers there following `references/company-profile-template.md` in the plugin root, and tell him that the other legal plugins will read the profile and skip those questions.